## `confirm`: what it sees and what to gate

`confirm` is the approval option of the beta browser toolset (`browser_toolset_20260801`) in the Anthropic TypeScript SDK, used to gate consequential members. It sees the member, its input and the tab's URL, but not what a click does. Have it ask a person for `javascript_exec` and `file_upload` everywhere. On sites where purchases, messages or accepting terms can happen, also ask for clicks, `type`, `key` and `form_input`.

```ts
import type { BetaConfirmContext } from '@anthropic-ai/sdk/helpers/beta/toolsets';

function alwaysAsk(ctx: BetaConfirmContext): boolean {
  return ['javascript_exec', 'file_upload'].includes(ctx.member);
}
```

The `alwaysAsk` helper above picks out the members that need a person on every site.